After weeks of staring at the landing page for her bakery's delivery service, Ines can no longer tell what a stranger sees on arrival. She needs a view of the page as it appears at a glance.

That glance is the first step in the framework of the design-critique skill, which is part of the Design plugin in Anthropic's anthropics/knowledge-work-plugins repository. The step is called First Impression and covers the first 2 seconds. It gives Claude these questions: "What draws the eye first? Is that correct?", "What's the emotional reaction?" and "Is the purpose immediately clear?"

For Ines, the questions concern whether the photo or the order button catches attention first and whether that is the right element, what feeling the page gives, and whether a visitor understands at once that it sells delivered bread. She starts the review by passing a screenshot to `/design-critique`.